**Claude with Amazon Bedrock: how the Claude Academy course is organized**

Claude Academy offers a course titled "Claude with Amazon Bedrock". It opens with a course introduction containing an overview of Claude models. Eight subject modules follow in this order: Working with the API, Prompt evaluations, Prompt engineering, Tool use, Retrieval Augmented Generation, Features of Claude, Model Context Protocol and Agents. A final assessment comes after them.

The first subject module, Working with the API, begins with accessing the API and making a request. It continues with multi-turn conversations, system prompts, temperature and streaming, and it finishes with controlling model output and structured data.

At the other end of the outline is the Agents module. Four of its lessons come first: Claude Code in action, enhancements with MCP (Model Context Protocol) servers, parallelizing Claude Code and automated debugging. Two lessons on Computer Use follow, one introducing it and one on how it works, and the module closes with qualities of agents.

Eight quizzes are spread through the course. Seven of them close a module: working with the API, prompt evaluations, prompt engineering, tool use, Retrieval Augmented Generation, features of Claude and Model Context Protocol. The eighth is the final assessment quiz. The outline lists no separate quiz for the course introduction or for Agents, so the final assessment quiz is the next one a learner meets after the Model Context Protocol quiz. The last item in the outline is a completion badge.